**Credentials for a deployed research analyst**

CLI credentials created by `ant auth login` stay on the developer's machine, so a deployed copy of the Chat SDK × Claude Managed Agents quickstart has to receive its configuration from the platform. That means setting `ANTHROPIC_API_KEY`, `CLAUDE_AGENT_ID` and `CLAUDE_ENVIRONMENT_ID` as environment variables or secrets. Forgetting one could otherwise surface as a failure deep inside the SDK on the first call. To get a 500 error naming the missing variable instead, the deployed host mounts `deployedApi()`.